`execution_identity` was added to Managed Agents agents in version 0.35.0 of Anthropic's TypeScript Bedrock SDK, the package `@anthropic-ai/bedrock-sdk`. That release was dated 2026-10-14 and also introduced native OpenTelemetry tracing on the client. Releases of the package before 0.35.0 predate the `execution_identity` addition.